`design_systems_migration_id` is an optional field on the `design_project_artifact_published` activity, which the Claude Compliance API returns from `GET /v1/compliance/activities` when a Claude Design project's content is published as a claude.ai artifact. It names the migration run that published the artifact, with a value such as "dsmg_01HX...". If no migration run was involved, the field is omitted. Its presence changes how `actor` reads: the actor is then the member who started the run, and that member need not own the project.